# Pre-release review: hooks in a Claude Code plugin

**Context.** A plugin author asked for review after testers reported that the plugin's hooks weren't running. The hooks are defined in `hooks/hooks.json` inside the plugin directory.

**Comment 1: say which symptom the testers saw.** "Hooks aren't running" covers three situations in Claude Code. The hooks may fail to load, which the **Errors** tab of `/plugin` reports. They may load and then produce `<hook name> hook failed` notices or a blocking error in the transcript. Or a hook may load cleanly and never fire. The tester's screenshot shows the **Errors** tab, so this is a load failure.

**Comment 2: the load message names the defect.** The screenshot reads `Couldn't load hooks from <path>`. That message, like `Failed to load hooks from <path>` and `Hook load failed`, appears in the **Errors** tab or in `claude plugin list`, and the fix is to correct the problem it names. Invalid JSON and a missing top-level `hooks` key are two such problems. Here the file has a JSON syntax error.

**Comment 3: validate before publishing.** A syntax problem in `hooks/hooks.json` can be caught from the shell ahead of release:

```shell
claude plugin validate <plugin-directory>
```

Please run it on the plugin directory before the next publish.

**Comment 4: an earlier build had a different error.** One tester saw `hooks path not found: <path>`. That wording, and the equivalent `Path not found: <path> (hooks)`, means no file exists at the path shown. Editing JSON won't address it. Either correct the path or add the missing file.